**The `core` tier of the knowledge-wiki quickstart**

`core` is the default corpus tier, meaning the default set of documents to fetch, in the knowledge-wiki quickstart of anthropics/claude-quickstarts. It contains 8 filings: annual reports, proxies, a 10-Q and the 8-Ks for the deal in the worked M&A due diligence example. Together they come to about 2.8 MB of text. The quickstart's demo questions and its measured comparison are both written for this tier.